The coffee supplier's bill is due on Friday, and Tomasz, who owns a café organised as a UG, has his company's books connected to Claude. He asks whether he can just tell Claude to pay it.

He cannot do that through the Legistry connector, the Claude marketplace connector for the bookkeeping of German GmbH and UG companies. Its listing says plainly: "Legistry führt keine Überweisungen aus." Legistry does not execute bank transfers. Payments enter only as bookings taken from bank statements.

Tomasz therefore has to make the transfer to the supplier outside Legistry. Once the payment appears on a bank statement, Claude can record it in the books. The connector's tool list includes `create_zahlung` (Zahlung means payment), but no money moves through Legistry. According to the listing, Claude asks the user's permission before every change, so Tomasz is asked before the booking is recorded.